An offer to try again comes before any error report when your authorization server can't complete its identity request to `auth.claude.com` and the cause isn't `access_denied`. While you make that offer, Claude's saved authorization request stays where it is. This applies to the Claude Platform beta in which people sign up for your product while adding your connector. A retry that still doesn't work ends in a redirect built from Claude's request, using its `redirect_uri` and its `state`, and the parameter to add is `error=server_error`.